Cancellation in the Model Context Protocol (MCP), as defined in specification version 2026-07-28, is an optional mechanism for ending a request that is still in progress. It works through notification messages. An MCP client that no longer wants the result of a request it issued earlier SHOULD send a cancellation notification indicating that the request should be terminated. The signal itself depends on the transport: on stdio it is the `notifications/cancelled` message, while on Streamable HTTP the client closes the SSE response stream instead.